No approval step stands between a Claude API developer and Claude Fable 5.2 (`claude-fable-5-2`). Teams that work through a cloud provider have five further routes to the model. AWS offers two of them, Amazon Bedrock (`bedrock-runtime`) and Claude Platform on AWS. Google Cloud also offers two: Claude Models on Google Cloud (Anthropic managed) and Claude Models on Google Cloud (Google managed). The fifth route is Microsoft Foundry.